**I'm new to this. What URL and headers do I need to send Claude a message with curl?**

Send the request to `https://api.anthropic.com/v1/messages`, the Claude Messages API endpoint. The beta reference example for Create a Message uses three headers: `Content-Type: application/json`, `anthropic-version: 2026-10-21`, and `Authorization: Bearer $ANTHROPIC_API_KEY`, which passes the API key stored in that environment variable. It also sets the curl option `--max-time 600`.

```bash
curl https://api.anthropic.com/v1/messages \
    -H 'Content-Type: application/json' \
    -H 'anthropic-version: 2026-10-21' \
    -H "Authorization: Bearer $ANTHROPIC_API_KEY" \
    --max-time 600 \
    -d '{
          "max_tokens": 1024,
          "messages": [{"content": "Hello, world", "role": "user"}],
          "model": "claude-opus-5-5"
        }'
```

The JSON after `-d` is the request body, here a single user message for the model `claude-opus-5-5`.